**One coordinate converter, requests routed to several Claude models. Can the size limits be constants?**

Not if the models span both resolution tiers. A rescaling helper works out what size Claude resized the image to from an edge limit and a token limit, and those must match the model you called:

| Tier | Arguments |
|---|---|
| Standard (the defaults) | `max_edge=1568`, `max_tokens=1568` |
| High-resolution | `max_edge=2576`, `max_tokens=4784` |

Consider a 1920×1080 image. A standard-tier model gets it at 1456x819, while it fits the high-resolution tier unchanged. If a high-resolution-tier model returns x = 960 and your converter keeps the defaults, it divides by 1456 and yields about 0.66 instead of 0.5. The mismatch is silent, and every coordinate shifts. Choose the pair per request, based on the model's tier.